**Exercise: three rows from the User profiles page, interpreted**

An app owner using Claude Platform OAuth linked billing (in beta) opens https://platform.claude.com/customers/user-profiles in the Claude Console. Each row is a user profile, the owner's record for one customer, with **Requests**, **Tokens** and **Your spend** for the last 28 days. Explain each observation before reading the answer.

**Row A: thousands of requests, and Your spend hasn't moved in weeks.**
This is what customer-paid traffic looks like. A request that the linked customer pays for raises **Requests** and **Tokens** and leaves **Your spend** alone. That column measures the owner's own cost for the profile's requests, before Anthropic applies credits. The customer's bill can't be read here, because the page displays neither the amount they paid nor their rates.

**Row B: a test request sent twenty minutes ago is absent.**
Nothing is necessarily wrong. The numbers refresh roughly once an hour, and an individual request may need a few hours to show up.

**Row C: the customer asks about activity from two months back.**
The list view stops at 28 days. Clicking the profile offers windows of 7, 28 or 90 days, and the 90-day window reaches that far.

**Follow-up 1: can a script collect usage so that nobody has to open the page?**
Yes. The back end can read usage with an Admin API credential.

**Follow-up 2: Row A's customer wants usage to stop at a fixed amount. Should the owner watch the page and cut them off?**
No. These figures shouldn't be used to halt a customer at an amount the owner picks. The customer's own spend caps are the tool that stops usage.